**List Invites and Get Invite (Anthropic beta organization API)**

List Invites and Get Invite are the two `GET` operations among the Invites endpoints of Anthropic's beta organization API, which deal with invitations to join an organization. List Invites is called on the base path and lists the organization's invites. Get Invite adds an `{invite_id}` segment to that path and retrieves the one invite that has the given ID.

```
GET /v1/organizations/invites               List Invites
GET /v1/organizations/invites/{invite_id}   Get Invite
```